**Q: Claude already knows general IP law, so why does the ip-legal plugin need to interview me before I use it?**

General IP knowledge isn't what the interview collects. The cold-start-interview skill of the ip-legal plugin, in Anthropic's anthropics/claude-for-legal repository, exists to learn how your particular practice does IP work, as opposed to how IP is done in the abstract. It tells Claude to treat the session as a first meeting with the practice and to record what it learns in a living practice profile, which is the plugin's config. That profile matters because every other skill in the ip-legal plugin reads it before doing anything.